A computer science lecturer preparing a class on agent design wants a real example of a system where the part that decides and the part that runs code live apart. Her students will ask how the halves stay in step.

Claude Managed Agents, Anthropic's suite of APIs for building and deploying production-grade agents, is built this way. Anthropic describes it as decoupling "the brain from the hands." Three pieces are involved. The harness, which calls Claude, runs separately from the sandbox, where code executes. The session connects the two: it is an append-only log of every model call, tool call and result. Anthropic's Applied AI team contrasts this with a common design in which the harness runs inside the same container as the filesystem it works on.